The grades 6–12 version of the formative data follow-up, in the English language arts reference of Anthropic's `k12-lesson-differentiation` skill, has Claude ask the teacher for exit ticket results or writing samples that show where inference or argument structure breaks down. The question comes after the tiered plan is generated. According to the reference, formative data at these grades usually confirms the default assumption about below-level students, vocabulary and background knowledge gaps, rather than inverting it.